**Enabling one-turn system messages on the Claude API and Amazon Bedrock**

Scoping a system message to a single turn is in beta and needs the value `mid-conversation-system-clear-at-2026-08-21`. Claude API requests carry it in the `anthropic-beta` header, while InvokeModel requests on Amazon Bedrock (`bedrock-runtime`) list it in the body's `anthropic_beta` array. The Python SDK takes it through `betas`:

```python
client = anthropic.Anthropic()

response = client.beta.messages.create(
    model="claude-opus-5-6",
    max_tokens=4096,
    messages=[
        {"role": "user", "content": "Draft a short status update."},
        {
            "role": "system",
            "clear_at": "next_user_message",
            "content": "Keep this reply under 50 words.",
        },
    ],
    betas=["mid-conversation-system-clear-at-2026-08-21"],
)
```

Leaving the value out produces an error such as `messages.3.clear_at: Extra inputs are not permitted`.